# Decision guide: does the managed profile or the Enterprise Admin Console control this Claude Desktop setting?

A managed profile is a macOS configuration profile, a Windows registry policy, or the Linux file `/etc/claude-desktop/managed-settings.json`. Three questions settle where a setting comes from on a device that has one.

**1. Does the profile set only app-behavior keys?**
If so, the console's settings apply. The exceptions are the keys that Claude Desktop takes from the profile alone.

**2. If it sets any other key, has the user moved the device to the console?**
If not, the device uses the profile's configuration. An administrator can prevent the move, or permit it only for their own organization. `forceLoginOrgUUID` counts as one of these other keys.

**3. If the device has moved, is the setting on this list?**
These still come from the profile:

* the network proxy keys
* `disableWslSessions`
* the keys that keep a device on its managed profile
* `isLocalDevMcpEnabled` set to `false`, only for local (stdio) servers in the console's managed MCP servers

Everything else comes from the console. That includes the inference provider, restrictions, telemetry, and the update, relaunch window, and re-check keys.

Two assumptions fail in the third case. First, a setting left unset in the console isn't filled in from the profile or from the profile's bootstrap server, so an administrator sets every needed value in the console. Second, the profile's inference provider or server isn't a backup: when Claude Desktop can't reach `api.anthropic.com`, the app doesn't fall back to either one.